The name `TryPickMessageStop` looks plausible, but the Claude API C# SDK has no such method. `RawMessageStreamEvent`, the type of each event in a streamed response, exposes TryPick methods that check which kind of event has arrived. Their names drop the `Message` and `Raw` prefix, so the method for the message stop event is simply `TryPickStop`. Code that was written with `TryPickMessageStop` should be changed to call `TryPickStop` on the event.